Get Chat Project Usage and Get Project Usage are separate analytics endpoints in the Claude API beta reference that carry the same description. Each returns per-project activity for a given day and uses cursor-based pagination. Their paths differ, as shown here in the same order.

```
GET /v1/organizations/analytics/apps/chat/projects
GET /v1/organizations/analytics/projects
```